**An active model does not guarantee that every request field still works**

Keeping the model ID current covers only part of Claude API maintenance. A request can name an active, fully supported model and still carry a field that has stopped being accepted, either because that new model rejects it or because a new API version dropped it across all models. Anthropic calls these changes API parameter deprecations. They happen occasionally and concern request parameters that no longer apply to current models, so a migration check covers the parameters in a request as well as the model.